The analyzer agent in the skill-creator plugin has a metrics step in its benchmark process, Step 4, Analyze Metrics Patterns. It examines three values from the benchmark runs: time_seconds, tokens and tool_calls. From them the agent determines whether the skill significantly increases execution time, whether resource usage shows high variance, and whether outlier runs skew the aggregates, which are the summary figures calculated across runs.